**Q: Switched my model to Claude Fable 5.1 and now requests that set `tool_choice` come back with a 400. What broke?**

A: Look at which `tool_choice` type you are sending. On Claude Fable 5.1 and Claude Mythos 5.1, the types `any` and `tool` both return a 400 error. `tool_choice` is the request setting that governs how the model uses the tools you supply, and Anthropic's changelog names those two types as the ones that fail on these models.

Changing from `any` to `tool`, or the reverse, won't help, because each produces the same 400. Anthropic's guidance is to use strict tool use or structured outputs instead. Find the requests that set either type and move them to one of those two features.